**Four mistaken beliefs about Anthropic's access to an EFS S3 bucket**

Each belief concerns the roles that the Enterprise Frontier Safeguards (EFS) CloudFormation template creates for a customer-held Amazon S3 bucket.

**"The maintenance role can adjust the bucket's settings."** Its `ReadBucketConfiguration` statement contains only read actions. They cover location, versioning, lifecycle, encryption, public access block, ownership controls, Object Lock, request payment, replication, metrics and inventory configurations, plus the bucket policy. None of them changes a setting.

**"Anthropic writes the inventory reports."** The S3 service, `s3.amazonaws.com`, delivers them to `inventory/` and `safeguards-data/inventory/`. The bucket policy permits that write only when `aws:SourceAccount` is the bucket's account, `aws:SourceArn` is the bucket, and `s3:x-amz-acl` is `bucket-owner-full-control`. The maintenance role then lists those prefixes and reads the reports with `s3:GetObject`.

**"The role behind 'Test setup' can open retained data."** That role is `anthropic-efs-${RoleDigest}-verify`, with source identity `anthropic-efs-verify`. It puts, gets, deletes and permanently deletes objects, and lists versions, only under `verify/` and `safeguards-data/verify/`. It reads the bucket configuration too. In the inventory folders, the only files it can read are `manifest.json` and `manifest.checksum`.

**"The role that stores data can also fetch it."** Writing and reading are split. `anthropic-efs-${RoleDigest}-ingest` (source identity `anthropic-efs-ingest`) handles puts and multipart aborts and part listings under `slab/` and `media/`. Fetching and listing objects and versions under `slab/`, `media/` and `slab-manifest/` belongs to `anthropic-efs-${RoleDigest}-read` (source identity `anthropic-efs-read`). Both sets of grants extend to the same folders under `safeguards-data/`.